**One chart for three pipeline versions**

Before a sprint review, Hana has scores from three versions of a document-answering system and is pasting them into slides one at a time. She built them from the Claude Cookbook guide "Retrieval augmented generation" (July 2, 2024), whose three Retrieval Augmented Generation (RAG) pipelines are basic RAG, summary indexing, and summary indexing with re-ranking by Claude.

The guide's Python notebook has its own helper, `plot_performance`, which compares all three in a single chart. After the Level 3 evaluation finishes, she runs:

```python
plot_performance(
    "evaluation/json_results",
    ["Basic RAG", "Summary Indexing", "Summary Indexing + Re-Ranking"],
    colors=["skyblue", "lightgreen", "salmon"],
)
```

The call takes the results path, a list of three pipeline names and a `colors` list of three colors. The published figures came from Claude 3 Haiku generating and Claude 3.5 Sonnet judging, so a re-run on current models will give different absolute values.